**One of our user profiles was restricted a while ago, and I've been waiting on `user_profile.enforcement_action_resolved` to learn that it's cleared. How long does that take?**

Don't wait for it. Anthropic doesn't send that event or its counterpart, `user_profile.enforcement_action_opened`, because delivery of the user profile events isn't live. An organization webhook endpoint (beta on the Claude API) is allowed to list both types in `enabled_events`, which makes the silence easy to misread.

To learn where the profile stands, use the catch-up check for user profiles: list your profiles by enforcement status. If the profile shows up in none of those lists, it has no open enforcement action, meaning no restriction or ban is open against it.